When a member of a Claude Enterprise organization can't create or view reports on the organization's Claude usage, their role is a likely reason. Unless access has been delegated, that ability belongs only to a Primary Owner, an Owner, an Admin, or someone in a custom role that has analytics view access. This is the default access rule for smart reports, and admins and owners are always able to run them.